**`Ctrl+C` while attached**

`Ctrl+C` keeps its standard interrupt behavior when you're attached to a Claude Code background session. One press cancels a running response or a `!` shell command and does not detach you. Pressing `Ctrl+C` twice on an empty prompt does detach, and the session is left running. Background sessions are full conversations that run without a terminal attached and are listed in agent view (`claude agents`), which is in research preview.